Getting a client from incoming transactions to closed books takes several steps: linking bank and card accounts, categorizing and matching transactions on arrival, reconciling every account against its statement, and closing. Alongside these, each client's chart of accounts, products, customers and vendors need to stay clean and current. Accounting and bookkeeping firms can do all of this from Claude through the Intuit Accountant Suite connector, which works on QuickBooks client books.